**Where to find a workflow run's result, or why it never started**

The `result` of a Claude Managed Agents workflow run arrives when the run ends, on `workflow_run.status_ended`. If the server refused to start the run, or reports an error of a run, the event to look for is `workflow_run.error`. Progress in between has its own types. Creation appears as `workflow_run.created`, activity as `workflow_run.status_running` or `workflow_run.status_idle`, and each phase's beginning and end as `workflow_run.phase_started` and `workflow_run.phase_ended`.